More personalized service for clients, made possible by freeing up advisors' time, is the benefit one firm claimed for connecting with Claude. By its account, the integration widens advisors' access to the firm's investment solutions, in line with its commitment to less time spent on complexity and more spent with clients. That statement, published on Anthropic's page for Claude for Financial Advisors, is Vanguard's.